**Tabletop exercise: the new project misbehaves mid-change**

This drill prepares operators of an MCP tunnel in Claude Enterprise for a failed no-gap change on one Docker Compose host. In the scenario, the files in `config/` are edited, the first Compose project is still serving, and a second project, named in the shell variable `NEW`, is starting from the same directory.

*Event 1.* The output of `docker compose -p "$NEW" logs tunnel-client` shows `relay authenticated`, and further down it shows `at capacity`.

Expected response: stop. The check needs `relay authenticated` to be present and `at capacity` to be absent. A log that lacks `relay authenticated` fails in the same way.

*Event 2.* On another run the tunnel client log is clean, and then a test tool call from Claude fails. A participant says that members are unaffected because the first project hasn't been stopped.

Expected response: correct that assumption. Both projects became able to take members' calls when the new tunnel client connected, one step ahead of the test.

*Event 3.* The participant removes the new project and declares the host safe.

```bash
docker compose -p "${NEW:?}" down
```

Expected response: that command is required before another attempt, and it is half of the recovery. The edit is still in the deployment directory. The first project shares those files and reads them the next time it restarts, so the edit has to be reverted or fixed at once.

The same two actions answer a failure at any of the three checks: the new proxy (whose log must show `mcp-proxy listening`), the new tunnel client, and the tool-call test.